**Worked example: three independent fixes in one repository with Claude Code**

Priya has three unrelated jobs in the same git repository: a flaky test, a dependency update, and a rewrite of a setup script. She wants to hand off the first two and handle the third in a session she steers herself.

She begins with agent view, a Claude Code feature in research preview that puts background sessions on one screen:

```
claude agents
```

From there she dispatches one session for the flaky test and another for the dependency update. Both might edit the same files, but a session dispatched from agent view moves into a worktree of its own before it edits anything. A worktree is a separate git checkout, so each session changes its own copy.

For the setup script she uses a worktree as well, since worktrees are meant for sessions you run yourself. She starts Claude in an isolated checkout and controls what gets copied into it. When the rewrite is done, she cleans the worktree up.

Partway through, Priya runs `claude agents` again. The screen shows every session and its state, and it indicates that the dependency session needs her input. She attaches to that session, answers its question, and leaves the test session alone because it needs nothing from her. Dispatching, watching state, and attaching on demand are the three things agent view is for.

Had she preferred a desktop view, the Claude Code desktop app offers one that covers all her parallel sessions. Running three sessions at the same time multiplies her token usage.